**Q: We rotate our agents' API keys on a schedule, so we meet the basic Zero Trust bar, don't we?**

Not according to Anthropic's guide "Zero Trust for AI agents". The guide says API keys with rotation policies should be treated as a known gap, not as a legitimate posture for Foundation, its lowest tier. Its reasoning is that rotating a credential that can be grepped out of a lockfile does not meaningfully raise the cost to an AI-assisted attacker. The order it recommends is to move to short-lived tokens first and then to bind credentials to hardware wherever you can. At Foundation, those short-lived tokens come from an identity provider, expire in minutes and refresh automatically.